Ahead of a program review, a discovery scientist might want a stack of papers summarized, and a medical writer might want to pressure-test a narrative about a mechanism of action. Anthropic's Claude Science product guide uses both cases to illustrate the surface meant for all staff, suited to everyday questions, quick queries and drafting through conversation. That surface is Claude Chat, the chat interface at Claude.ai, reachable from a browser, a desktop or a mobile device.